Aisha's search tool for a farm co-op's equipment guide shows a number beside each passage it finds. She sorted the list with the biggest number on top, and now the weakest match appears first.

Her sort order is backwards if those numbers are cosine distances. In retrieval-augmented generation (RAG), the vector store compares the question's embedding, its numeric representation, with the embeddings of stored text chunks. When results are scored by cosine distance, a lower value indicates higher similarity, so the chunk with the smallest distance is the most relevant.

The Claude Academy course "Building with the Claude API" shows this in its example: a chunk at distance 0.71 is the closest match, and a chunk at 0.72 comes second. Aisha should put the smallest distance at the top of her list.